For a demo, a car-wash chain's developer opens two terminals on one laptop and starts two workers, so that two maintenance agents share the same equipment notes live. The second job fails.

Both are self-hosted Claude Managed Agents (beta) sessions attached to one memory store, and a store always mounts at the same path under `/mnt/memory/`. One filesystem therefore cannot hold that store for two sessions at once, and a worker fails the work item when something already exists at the path.

The fix is a separate filesystem for each session. Running one sandbox per session provides that automatically, with a writable `/mnt/memory` in the sandbox image. More machines are not required, because a single host can run many of these sandboxes side by side.